**Deny-lists and hook arrays in Claude apps gateway policies**

Deny-lists and hook arrays form one class of keys in the Claude apps gateway's managed policies, configured in `gateway.yaml`. For these keys, the gateway takes the union of the specific policy and the `match: {}` catch-all base, so entries from both apply. The class consists of:

* `permissions.deny` and `permissions.ask`
* `disabledMcpjsonServers` and `deniedMcpServers`
* `blockedMarketplaces` and `deniedModels`
* the `hooks` event-type arrays